Why ask an identity provider for JWTs that expire quickly? When a back end authenticates its OAuth app for signing in with Claude, a beta feature, the JWT that it sends is usable by anyone who captures it, for as long as it remains unexpired. A brief validity period shrinks that window. The period also can't exceed what the issuer allows as its maximum, 1 hour unless the default has been changed. These JWTs are called client assertions.